`sub` is the claim that identifies the caller in an OIDC token from the AWS STS `GetWebIdentityToken` API. It holds the ARN of the IAM role that made the call, in the form `arn:aws:iam::<account>:role/<role-name>`. In Workload Identity Federation (WIF) for the Claude API, a federation rule maps matching tokens to an Anthropic service account, and it matches this claim through the `subject_prefix` field of its `match` object:

```json
"match": {
  "subject_prefix": "arn:aws:iam::123456789012:role/inference-worker",
  "audience": "https://api.anthropic.com"
}
```